**Q: Since claude.ai, the Claude desktop and mobile apps, and Cowork all use the same directory, I assumed every part of my published plugin would load everywhere. Is that right?**

That assumption doesn't hold. The directory is shared, so your published plugin is listed in one place for claude.ai, the Claude desktop app, the Claude mobile apps, and Cowork. Loading is a separate matter: which of the plugin's components load depends on the surface, meaning the app where someone is using it. A component that loads in one of these apps isn't guaranteed to load in another.

Anthropic lists which plugin components load on each surface, so compare your plugin's components against that list before you tell users what to expect in a particular app.